Jonah coordinates volunteers for a food bank. His task tracker now shows its board inside his Claude conversation, complete with buttons, and he hesitates to click because he doesn't know how much that board can change in the real account.

The board is the app of an interactive connector, which lets a person work in a connected service without leaving Claude. What the app can do in the service is limited to what Jonah allowed when he connected the connector.

Inside that access, the app can use its own connector's tools without a prompt, such as when he selects something in it, and the change can happen in the service immediately. Jonah should check what a button does before selecting it, as he would on the tracker's own site.